# Handover memo: administering our Claude Platform on AWS organization

You are taking over as administrator, so here is where the recurring jobs are done.

**Getting in.** We use the standard Claude Console at `platform.claude.com`, and access is federated through AWS IAM. Assume an IAM role that has `aws-external-anthropic:AssumeConsole`, then open the Claude Platform on AWS page in the AWS Console. Select **Admin** or **Developer** and click **Sign in**; the AWS Console issues a JWT and sends you to the Claude Console. Several jobs below need Admin.

**Workspaces.** The Claude Console's **Workspaces** page lists them per region, and as Admin you can create, rename, and archive them there. The page works through the AWS gateway, spend limits excepted, so what you can view and manage also depends on your principal's IAM policies. That is true for both roles. The AWS Console has its own **Workspaces** page for the same three actions.

**API keys.** Stay in the AWS Console for these, under **Claude Platform on AWS → API keys**. The Claude Console has no such page for us.

**AWS KMS keys.** Everything happens on the Data retention page, `platform.claude.com/data-controls/retention`, and the dropdown menu at the top decides what you see:

1. Select **Organization** to reveal the **Encryption keys** section. Registering a key there takes the Admin role.
2. Select a workspace to attach a registered key to it, then choose the key under **Encryption key**.

The Data retention page is also home to the **HIPAA compliance** card, which is for the Admin role in organizations with an active private offer.